An IT administrator for a packaging plant configured one system as recording local plant time, yet the records coming out of it appear shifted. She wants to know whether an assistant reading that data would trust her setting or trust the rows.

The skills in Anthropic's Claude for Manufacturing plugin are told to choose neither. The plugin's shared file `absent-is-not-zero.md` says that when the declared configuration and the observed data disagree, the skill should report the disagreement. Its wording is blunt: "Do not pick." The reason is that a real clock skew, where a system's clock is offset from the time it should show, is a finding worth surfacing to the plant's IT. Under that instruction, the mismatch appears in the output, where the administrator can see it.